**Q: Does Canopy repeat every field three times for create, update and read? What's the pattern?**

It avoids the repetition by deriving from one base. For projects, issues and sprints, the Canopy build plan (in Anthropic's archived riv2025-long-horizon-coding-agent-demo repository) puts the input fields in a Create schema. The Update schema is that schema with Zod's `.partial()` applied, and for issues and sprints an `.extend()` adds further fields. The full entity extends the Create schema with an `id` and other fields, then merges `TimestampFields`, which supplies `createdAt` and `updatedAt` as `z.string().datetime()`. Sprints show all three steps:

```typescript
export const UpdateSprintSchema = CreateSprintSchema.partial().extend({
  status: SprintStatus.optional(),
});

export const SprintSchema = CreateSprintSchema.extend({
  id: z.string().uuid(),
  status: SprintStatus.default('future'),
  completedAt: z.string().datetime().optional(),
  velocity: z.number().default(0),
}).merge(TimestampFields);
```

For projects, `UpdateProjectSchema` is simply `CreateProjectSchema.partial()`.